The text watermark that Anthropic applies to output from supported Claude models holds no information about the developer who made the request. Information about the developer's organization is absent from it too. If a company publishes text that a supported Claude model generated for it, the watermark in that text contains nothing about the company or about the engineer who called the Claude API.